Priya maintains a booking app for a small gym chain, and her GitLab tracker holds a carefully written issue for a waitlist feature that nobody has had time to start. She would like a first working draft that she can review rather than a blank branch.

Claude Code GitLab CI/CD, a beta integration maintained by GitLab, runs Claude Code inside pipeline jobs and can turn an issue into a merge request (MR). Priya leaves this comment on the issue:

```text
@claude implement this feature based on the issue description
```

Claude reads through the issue and the codebase, writes its changes in a branch, and opens an MR for her to review. For a comment to start the job, her project needs the optional mention-driven trigger: a "Comments (notes)" webhook and a listener that calls the pipeline trigger API when a comment contains `@claude`.